**One of our engineers says she can just put `disableAllHooks` in her own Claude Code settings and skip the hooks we deliver from the Enterprise Admin Console. Is she right?**

She isn't. A developer's own `disableAllHooks` doesn't stop the hooks that come from the Enterprise Admin Console, which Claude Code 2.1.336 or later applies as managed settings. She can add hooks, though: by default, a developer's own hooks run alongside the console's hooks. To prevent that, set `allowManagedHooksOnly`, and the developers' hooks no longer run. Other routes around your hooks do exist. A developer who signs out, or who starts `claude` with `--bare`, uses Claude Code in the terminal without them, unless you require the sign-in with managed settings.